**It looks to me like the KPI tiles, charts and table in a build-dashboard page all share one card style. Is that actually so?**

Yes. In the `/build-dashboard` skill of Anthropic's Data Analyst plugin, `.kpi-card`, `.chart-container` and `.table-section` each carry the same four declarations: a white background, rounded corners, identical padding and a light shadow.

```css
background: var(--bg-card);
border-radius: var(--radius);
padding: 20px 24px;
box-shadow: 0 1px 3px rgba(0, 0, 0, 0.08);
```

`--bg-card` is `#ffffff`. The corner radius comes from one of two shared spacing variables on `:root`, `--radius: 8px`. The other, `--gap: 16px`, sets the gaps in the KPI and chart grids, the margins below those rows and the container's padding.